**If my tool handler returns a Go `error`, do I have to catch it and build a failure message for Claude myself? I'm using the tool runner in the Anthropic Go SDK.**

No. Return the error from the handler and the runner converts it automatically into a tool result with `is_error: true` that carries the error message. That result is sent back to Claude, which can then recover or try a different approach.

```go
func handler(ctx context.Context, input MyInput) (anthropic.BetaToolResultBlockParamContentUnion, error) {
	if input.City == "" {
		return anthropic.BetaToolResultBlockParamContentUnion{}, errors.New("city is required")
	}
	// ...
}
```

With this handler, a call that omits the city produces an error result containing "city is required", and Claude reads that text.